**Fixing tool declarations on a message thread**

A customer support bot for an internet provider runs line diagnostics that finish minutes later. Its conversations live on message threads in the Claude Messages API. An error says the request needs an entry for the wait tool, so the developer plans to add it to the next request on the thread.

That route is closed, because a continue request on a message thread can't send `tools`. To declare the wait tool, he replays the conversation in a new create request that includes it.

Turning async tool calls into ordinary calls, each with one final result, works the same way on a thread. He edits his own copy of the conversation and then replays that copy in a new create request. For both fixes, the application's own record of the conversation is what gets sent.